The outreach-composer skill in Anthropic's Small Business plugin says to record every stop reason, meaning the cause that ended an outreach sequence. The causes it lists are a reply, a removal request, a hard-bounced email, and four touches with no engagement. The record exists because the next run needs to know what happened. The skill adds that contacting someone the business owner already burned is worse than not contacting them at all.